A record label's catalog tool asks Claude to fix inconsistent track listings in an uploaded file. Staff want a step-by-step history of each job, so the developer considers prompting Claude to narrate every action in a special format.

A Claude API response from the code execution tool, which runs code in a sandboxed container, already has that structure. Text blocks and tool blocks are interleaved, and each type has its own role:

- `text` is Claude's explanation.
- `server_tool_use` is what Claude is doing.
- `text_editor_code_execution_tool_result` reports the results of file operations, such as creating, viewing or editing a file.
- `bash_code_execution_tool_result` holds code execution output.

The developer can loop over the blocks and render each by type: explanations as paragraphs, `server_tool_use` as action rows, and `text_editor_code_execution_tool_result` as the outcome of file work.